**Q: I heard the Admin API covers spend limits, plugins and Claude Academy enrollments. We have one Claude Console organization and one Claude Enterprise organization. Will those work for both?**

They work only for the Claude Enterprise (claude.ai) one. These Admin API endpoint families are not available to Claude Console (Claude Platform) organizations:

- plugins
- project tags, which are in beta
- Claude Tag, also in beta
- spend limits
- Claude Academy enrollments

Claude Academy enrollments carry one more condition. A Claude Enterprise organization that has HIPAA readiness enabled cannot use those endpoints either. In your setup, the Console organization gets none of the five, and the Enterprise organization gets all five unless HIPAA readiness is turned on, in which case Claude Academy enrollments drop out.